**API additions in Anthropic Python SDK 1.14.0**

Version 1.14.0 of the Anthropic Python SDK, dated 2026-10-14, added four API features. Telemetry destinations joined the Admin API, and a telemetry destination test endpoint came with them. Agents in Managed Agents gained `execution_identity`. Spend limit lists gained an error named `organization_type_not_supported`. All four shipped in the same release.